Planning sprints in the Canopy app involves a POST or GET at `/projects/:id/sprints` (`createSprint`, `listSprints`) and a PUT at `/sprints/:id` (`updateSprint`). A project's board is read with a GET at `/projects/:id/board` (`getBoard`) and changed with a PUT at `/boards/:id` (`updateBoard`), whose body follows `UpdateBoardSchema`.

```typescript
updateSprint: { method: 'PUT', path: '/sprints/:id', body: UpdateSprintSchema, response: SprintSchema },
updateBoard: { method: 'PUT', path: '/boards/:id', body: UpdateBoardSchema, response: BoardSchema },
```

These three sprint routes and two board routes come from the endpoint map in the Canopy build plan, found in the archived anthropics/riv2025-long-horizon-coding-agent-demo repository.